**Claude for Work at IG Group: Department Comparison**

Different functions at IG Group, an online trading and financial services company, put Claude to different uses. The table compares them as Anthropic's case study reports them.

| Function | What Claude is used for | Reported result |
|---|---|---|
| HR | Generating feedback templates and suggesting effective language for different scenarios | Several executive committee members use it to streamline performance reviews |
| Marketing | Content creation and translation into various languages | Triple-digit improvements in speed-to-market |
| Analysts | Writing SQL queries and automating routine data processing tasks | About 70 hours saved weekly through AI-assisted analytics and query handling |
| Technical teams | Quality assurance (QA) | Development teams report QA expedited "to an unprecedented speed" |

The HR application helps managers align with performance management approaches. Olga Pirog, who leads IG Group's Data and AI transformation team, said executives find it helpful for reviews because it handles nuances well and saves time while keeping a high quality bar.

Marketing faces a problem of volume. Pirog said IG Group needs an immense amount of content in various languages, and that Claude's writing and translation capabilities enabled the company to scale globally.

On the technical side, the evidence takes two forms. The analysts' result is a count of hours, while the QA result is a description from the development teams with no figure attached.

Three further results in the case study's headline list are not tied to one named department: a 100% productivity increase in certain cases, a payback period of less than 3 months on IG Group's AI investment, and a significant reduction in outsourcing costs.